A Swift app may need a Claude model whose ID isn't among the constants shipped with the beta Claude for Foundation Models package for Apple platforms. The package won't infer what such a model accepts, and the lack of a guessing shortcut is intentional. Instead, construct a `ClaudeModel` from the ID plus explicit `capabilities`, then hand it to `ClaudeLanguageModel` as `name:` along with the credential in `auth:`.

```swift
let model = ClaudeModel(
  id: "claude-experimental-x",
  capabilities: .init(samplingParams: false, effortLevels: [.low, .high])
)
ClaudeLanguageModel(name: model, auth: auth)
```